**A channel that is set up but has none of the requested settings**

Consider a Set Up Slack Channel request that sends a valid `model` along with `instructions` longer than 8,192 characters. The refused instructions keep the model from being saved too. If the request set up the channel, though, it remains set up, and the corrected values can go through Update Slack Channel. This is how the Claude Tag API, a beta for Claude Enterprise organizations only, handles any refused value in `settings`.